**When an operator flips our support agent into "no refunds today" mode mid-chat, we rewrite the system prompt. A colleague says there's a cache-friendly alternative, but I figured it needs a beta header. True?**

The alternative exists, and it needs no beta header. Editing the system prompt mid-session invalidates the Claude API prompt cache. On models that support mid-conversation system messages, leave the system prompt alone and append a message of this shape to `messages[]`:

```
{"role": "system", ...}
```

The cached prefix stays intact. Supporting models treat the appended message as an operator-authority instruction rather than as user text, which suits a policy change like yours.

Not every model supports this. On those that don't, fall back to a `<system-reminder>` text block in the user turn.